**Which MCP Events method lists the subscriptions my client currently has on a server?**

None does. In the MCP Events extension (`io.modelcontextprotocol/events`, in Beta), the list of subscriptions belongs to the client, and servers expose no method for enumerating them. `events/list` can look like the answer, but it returns the event types a server offers, each with its `name`, `inputSchema`, `payloadSchema` and `delivery` modes.

Keep your own record of what you subscribed to, along with the latest cursor (the opaque stream position) for each subscription. Because the client holds that list, it can rebuild the server-side state at any time.